# Troubleshooting models in Claude Desktop on Claude for Government

**A colleague's model picker lists different models.**
The model picker is the control that shows and switches the Claude model. Its list depends on the seat tier that your organization has assigned to you, so people on different tiers may see different lists. Find out first whether you and your colleague share a tier.

**A colleague on the same seat tier has a model that you lack.**
Some models need a newer version of Claude Desktop. Update the app, or ask your IT administrator to update it. The same fix applies when an error message says that a model needs a newer version.

**The app shows Access denied, or says that a model isn't available to you.**
These messages can appear when a model has left your seat tier, because such a model stops working at once. Fully quit Claude Desktop and reopen it so that the picker updates, then choose another model.

**One model is listed twice.**
Versions of Claude Desktop before 2.31226.0 show two entries for a model that offers the 1M context window. The context window is how much of a conversation Claude keeps in view at once, and 1M means about one million tokens (short pieces of text, each roughly a word or part of one). To be sure of the larger window, check that the entry marked **1M context window** is selected when you start new work. In Code, the entry is marked **1M**.

**A note appears that begins "This conversation is long."**
The note reports the size of the conversation in tokens. You can keep going.